**I figured the only way to get a file name onto a Claude API upload from Ruby was passing a `Pathname`. But what if I want to pick the name myself?**

`Pathname` isn't the only route. The Anthropic Ruby SDK has `Anthropic::FilePart`, a wrapper that holds the file's contents and lets you control the file name, the content type, or both. Build one and hand it to `anthropic.files.upload` as `file:`:

```ruby
anthropic = Anthropic::Client.new

file = Anthropic::FilePart.new(
  File.read("/path/to/file"),
  filename: "/path/to/file",
  content_type: "..."
)
file_metadata = anthropic.files.upload(file: file)

puts(file_metadata.id)
```

The contents are the first argument. Put the name you want in `filename:` and replace the `"..."` placeholder in `content_type:` with your file's type.